**My understanding is that Fountain customers can build their own agents and aren't restricted to one Claude model. True?**

True. Fountain, a frontline workforce management platform, offers this through Fountain Agent Studio. Anthropic's case study describes Agent Studio as the ability for customers to build and test their own bespoke agents using any Claude model. Claude models run inside these customer-generated agents, and the case study names Sonnet and Opus as models with which users can build additional agentic capabilities. It does not give version numbers for either one.